**Q: Our network admin asked what to open up for an app built on the Zoom Meeting SDK for Windows. We're seeing timeouts at startup. What do I tell them?**

Timeouts during initialization are one of the network symptoms in the Zoom plugin's troubleshooting guide, along with the `AUTHRET_NETWORKISSUE` and `MEETING_FAIL_NETWORK_ERR` error codes. The guide lists these required firewall rules:

- Allow outbound HTTPS on port 443 to `*.zoom.us`.
- For government, allow outbound HTTPS on port 443 to `*.zoomgov.com`.
- Allow UDP ports 8801-8810 for media.

It adds a condition about proxies: the machine should not sit behind a proxy that requires authentication, unless the proxy is configured.